# Worked example: reading a sample cost report response

Below is an illustrative 200 response from `GET /v1/organizations/analytics/cost_report`, the legacy cost report for Claude Enterprise organizations, which requires a `read:analytics` key. New integrations should use `GET /v1/organizations/analytics/cost`.

```json
{
  "data": [
    {
      "ending_at": "2019-12-27T18:11:19.117Z",
      "results": [
        {
          "amount": "amount",
          "claude_tag_category": "dm",
          "claude_tag_user_id": "U0123ABCDEF",
          "context_window": "0-200k",
          "cost_type": "code_execution",
          "currency": "USD",
          "inference_geo": "global",
          "list_amount": "list_amount",
          "model": "claude-opus-5-5",
          "product": "chat",
          "rbac_group_id": "rbac_group_012rppKaSVsmTo6NqRDXQXNF",
          "requests": 0,
          "slack_channel_id": "C0123ABCDEF",
          "speed": "fast",
          "token_type": "cache_creation.ephemeral_1h_input_tokens"
        }
      ],
      "starting_at": "2019-12-27T18:11:19.117Z"
    }
  ],
  "data_refreshed_at": "2019-12-27T18:11:19.117Z",
  "has_more": true,
  "next_page": "next_page",
  "organization_id": "org_013FP9SaFPBg7Kw7fetjn6cF"
}
```

Start at the outermost level, where there are five keys: `data`, `data_refreshed_at`, `has_more`, `next_page` and `organization_id`. The organization here is `org_013FP9SaFPBg7Kw7fetjn6cF`, and `has_more` signals that another page exists.

Inside the row, the dimension values show what each grouping looks like. The model is `claude-opus-5-5`, the product surface is `chat`, the context-window pricing tier is `0-200k`, the inference region is `global` and the speed mode is `fast`. `code_execution` is a cost component, `cache_creation.ephemeral_1h_input_tokens` is a token type, and `dm` is the Claude Tag (Claude in Slack) category for direct messages with Claude.

Three identifiers also sit in the row. `rbac_group_012rppKaSVsmTo6NqRDXQXNF` is an RBAC group, meaning a team. `C0123ABCDEF` is a Slack channel. `U0123ABCDEF` is a Slack user ID and not a claude.ai user ID.

Treat this row as a display of field shapes rather than a realistic result. `claude_tag_user_id` cannot be combined with `group_by[]=rbac_group_id`, `token_type` is null unless `cost_type=tokens`, and `requests` is null when grouping by `cost_type` or `token_type`.